When Claude reads a file that a Claude Desktop user uploaded, the content it reads joins the conversation and is sent to the organization's inference provider. The file itself remains on the user's device. In an Enterprise Admin Console deployment, four kinds of data are kept on the device this way and aren't stored by Anthropic: uploaded files, memory, projects, and conversation history.